A small consultancy sells two Claude agents: one patches client codebases and one writes research briefs. Before turning on prompt caching, which bills repeated input at a lower rate, the founder wants a rough sense of scale for each.

Anthropic's own pricing of benchmark runs covers both kinds of work. On the coding side, SWE-bench Pro tasks at default effort cost 3.3 times as much without caching on Claude Opus 5.5 and 3.1 times as much on Claude Sonnet 5.5.

On the research side, DeepResearch Bench II runs read 89% to 93% of their input tokens from the cache:

| Model | Per task, uncached | Per task, cached |
| --- | --- | --- |
| Claude Fable 5.1 | $40.58 USD | $5.64 USD |
| Claude Sonnet 5.5 | $5.13 USD | $1.05 USD |

These figures are internal and directional, so the founder should confirm them on client tasks.